A ferry operator's transcript browser is getting a "content removed" badge. The developer plans to show it whenever a message contains this empty pair:

```text
<system-note></system-note>
```

The badge would claim more than the data supports. In Claude Tag and the new projects experience, Compliance API remote session transcripts (Claude Enterprise only) can carry `<system-note>` inside a `text` block. It holds a note for Claude, such as how to handle the message or what changed in the session.

The transcript can omit some or all of the text between tags that Anthropic added. The tags stay, and no field flags the omission. A partly filled note may therefore be shortened without any sign. An empty pair, in turn, is not proof that anything was removed, since a person can type these tags. The browser should display the tags and their contents as returned, without the badge.